A sales-notes agent starts cleanly, works for a while, and then fails on its first call to the CRM because the credential was wrong. Its developer had assumed that a successful start proved the connections were fine.

In Claude Managed Agents, Anthropic's hosted agent service, `sessions.create()` catches only part of this. It returns a 400 when `limited` networking blocks one of the agent's MCP server hosts. A wrong credential, or a blocked host that the agent reaches only from the sandbox at run time, surfaces on first use.

Jobs that depend on MCP servers, credentials or locked-down hosts get one cheap probe turn first:

```
Confirm you can reach the CRM and list 1-2 items; don't start the task
```

He verifies the reply and then sends the real kickoff. An agent with no external dependencies skips the probe.